`bill_to: "user_profile"` inside `billing_policy` gives a Linked billing (beta) request two possible outcomes. The Claude API bills the customer, or it refuses the request. It never falls back to charging you, the operator. When `/v1/messages` refuses such a request, the code for the refusal is in `error.details.error_code`, with values such as `user_profile_not_billable` or `linked_organization_spend_limit_reached`.